A freelance developer copied import lines from an older tutorial, and nothing resolves against the packages he just installed. He wants to know which package each piece comes from when one server has to work both locally and over HTTP.

The complete example server in the mcp-builder skill (Anthropic's anthropics/skills repository) targets v2 of the MCP TypeScript SDK and opens with these imports:

```typescript
import { createMcpExpressApp } from "@modelcontextprotocol/express";
import { toNodeHandler } from "@modelcontextprotocol/node";
import { createMcpHandler, McpServer } from "@modelcontextprotocol/server";
import { serveStdio } from "@modelcontextprotocol/server/stdio";
import * as z from "zod/v4";
```

`McpServer` and `createMcpHandler` live in `@modelcontextprotocol/server`, and `serveStdio` sits in its `/stdio` subpath. The Express app helper comes from `@modelcontextprotocol/express` and the Node adapter from `@modelcontextprotocol/node`; those two packages are needed only for Streamable HTTP. Zod, the schema library, is imported from `zod/v4`. His old lines used the v1 package, `@modelcontextprotocol/sdk`, which most published examples still show.